A parking-garage operator's Go service asks Claude to summarize occupancy. A colleague from a Java team suggests changing a request setting mid-loop to make an unwanted reply disappear. The developer tries it, and the reply stays in the conversation.

That trick doesn't exist in the Go SDK's tool runner for the Claude API (beta). Unlike the other SDKs' runners, this helper, which executes tools and tracks history, appends the assistant message and tool results unconditionally. Editing parameters cannot suppress that step.

Edits do still shape the future. `Params` is a public field, and changes made between `NextMessage(ctx)` calls apply to the next API request:

```go
message, err := runner.NextMessage(ctx)
if err != nil {
	log.Fatal(err)
}
if message != nil {
	runner.Params.MaxTokens = 2048
}
```

The following request gets a 2048-token limit, and the earlier turn remains in the history.